**Q: What exactly does Claude hand to each source-extract subagent in alts-brief, and how does it know which tools to name?**

The alts-brief skill in Claude for Financial Advisors tells Claude to take a platform's tool names from its own tool list or, where they are not there, from a `ToolSearch` by the platform's name. Every name found goes into the dispatch exactly and in full, because a read calls only the tools it is named. If Claude finds none, the dispatch says so and is still sent.

Besides the tool names, each dispatch receives the household identity, the one system to query, the field schema for its step, and the time window that its step states.